# Reading Claude Academy progress through the Claude API

The Claude API's beta organization endpoints include one for tracking how an organization's members are doing in Claude Academy courses. The endpoint is named List Academy Enrollments, and it is called with a GET request:

```
GET /v1/organizations/academy/enrollments
```

The call lists the Academy Enrollments of the organization's members. An Academy Enrollment shows the progress of one member in one Claude Academy course. The unit therefore has two coordinates, a member and a course. It does not summarize a whole course across the organization, and it does not summarize everything one person has studied. In the API, this unit is represented by the `BetaAcademyEnrollment` object, described as one member's record in one Claude Academy course.

The beta Academy Enrollments API also defines a status type, `BetaAcademyEnrollmentStatus`. It is a union, meaning that a value of the type takes exactly one of several listed forms. Four forms are defined:

- `BetaAcademyEnrollmentEnrolledStatus`, for enrolled
- `BetaAcademyEnrollmentInProgressStatus`, for in progress
- `BetaAcademyEnrollmentCompletedStatus`, for completed
- `BetaAcademyEnrollmentWithdrawnStatus`, for withdrawn

These three pieces answer different questions. The path `/v1/organizations/academy/enrollments` is where the records are listed. The `BetaAcademyEnrollment` object is what a single record is. The `BetaAcademyEnrollmentStatus` type names the four states of enrolled, in progress, completed and withdrawn. The endpoint is in beta, and each of these type names begins with `Beta`.